The `config-guide` skill, the configuration reference in the claude-tag-troubleshoot plugin for Claude Code, gives this advice about integrating @Claude with a service: "Use a preset whenever one exists for the service you're integrating." A preset is a one-click integration template in the admin UI, and picking one generates the integration's credential, its network rule and any applicable MCP server entries. The advice is conditional on a preset being available for that particular service.